A streaming service generates episode summaries with Claude Models on Google Cloud (Anthropic managed). Its site reliability engineer is listing the cloud resources to prepare so that safety data lands in company-owned storage, with encryption keys the company manages.

Enterprise Frontier Safeguards (EFS), a beta offering that gives eligible organizations Zero Data Retention, uses Google's services for both on this platform. The bucket is in Google Cloud Storage. Customer-managed encryption keys (CMEK) are in Google Cloud KMS.

Two guides cover the work: "Set up Enterprise Frontier Safeguards on Claude Models on Google Cloud (Anthropic managed)" for EFS, and "Set up CMEK with Google Cloud KMS" for the keys. The engineer should note that attaching a key is permanent and turns off some features. The similarly named Claude Models on Google Cloud (Google managed) is a separate offering, where EFS access comes through the Anthropic account team.